A paging loop written for a school-bus routing company reads all alert URLs registered with Anthropic. Run against a newly set up organization that has registered none, it crashes while looking for a cursor.

Those URLs are organization webhook endpoints, a beta feature of the Claude API, listed by `GET /v1/organizations/webhooks` with the `anthropic-beta: webhooks-2026-10-07` header or by `client.beta.organization.webhooks.list()` in Python. An organization without endpoints gets this response:

```json
{
  "data": [],
  "has_more": false
}
```

The loop should test `has_more` first. Only when it is `true` does the response's `last_id` go into `after_id` to request the following page. A page holds up to 20 endpoints by default, and `limit` raises that to as many as 100, which exceeds the 32 endpoints an organization can have.